**`output_config.format`: current field, no header**

`output_config.format` holds the schema for JSON outputs in a Claude API request, and it works without any beta header. It takes over from `output_format`, the field used during the structured outputs beta, which is deprecated. In the Anthropic Ruby SDK, a class extending `Anthropic::BaseModel` goes into this field:

```ruby
message = client.messages.create(
  model: Anthropic::Model::CLAUDE_OPUS_5_6,
  max_tokens: 1024,
  messages: [{ role: "user", content: "Extract the contact: John Smith (john@example.com)" }],
  output_config: { format: ContactInfo }
)
```

`ContactInfo` is that class, and the SDK derives the JSON schema from it.